**Sharing state or running invisibly in a Zoom meeting app**

Some Zoom Apps have no visible interface at all and work through events and REST API calls; these are background apps. Others are built around shared state, using `startCollaborate`, `connect` and `postMessage`, and they belong to the type named Collaborate. The two are among five app types set out by the In-Meeting Apps guide, which the Zoom plugin for Claude includes in Anthropic's `knowledge-work-plugins` GitHub repository.